For a fillable registration form to look like it belongs with an event's other materials, its colors, text or layout have to follow the same style. Claude can match that style when it is given reference files, for instance the event's flyer or its branding guidelines in PDF format. Uploading such brand materials and style preferences counts as required context for building an interactive PDF form with Claude.